A question about a customer can be answered from one system's view of that customer or from the whole relationship. To ground every query in the whole relationship, the Cora plugin for Claude keeps persistent memory across CRM (customer relationship management) records, support tickets, product usage, calls and Slack, according to its Claude Marketplace listing. Cora's name for the component that holds this memory is the Account Brain.